A reading of 2% can describe two different incidents: one where the figure stays flat, and one where it doubles every ten minutes. The current value alone does not show which is happening, so the last few points of the series need a look as well. Ranking the trend above the level in this way is advice from the investigation checklists of `incident-investigate`, a skill in the claude-tag-oncall plugin.